Claude Sheets, the beta in which Claude builds a spreadsheet from a prompt, lets users carry their work on in other tools. In its announcement of November 10, 2026, Anthropic named four of them: Airtable, Asana, monday.com and Smartsheet. It introduced the four with the word "including," so they were given as examples and not as a closed list.